Download file content in the Claude Compliance API can return plain text under a document's original name. For some documents attached to Claude Enterprise chats, including Word files, PowerPoint files and some PDFs, claude.ai stores only the text it extracted. The endpoint serves that text, and the original document is not available through the Compliance API. The file name, `mime_type` and the `Content-Type` header can all still name the uploaded format, so determine the real format by inspecting the returned bytes.